**An SSH session action that got only the usual permission check**

In a third-party Claude Desktop deployment, an action in an SSH session can pass with nothing beyond the usual permission check, although a hook was meant to run. Giving the tool's exact name the value `allow` in the server's `toolPolicy` keeps the hook running, at the cost that Chat and Cowork no longer ask before using that tool. The skipped kind, since v6.6395.0 of 2026-11-17, is an `mcp_tool` hook calling a `managedMcpServers` server on the person's computer.